Kwame heads learning and development at a department store group. The technology team is about to trial an AI tool, and he worries that the trial will drag on without proof and that cashiers, buyers and marketers will never take it up.

Both worries fall within what Anthropic's "The enterprise AI transformation guide for retail" sets out to teach. On the trial, the guide aims to show how to structure pilots that demonstrate value quickly while building organizational capability, so a pilot has two jobs at once. On the people side, it aims to explain what Anthropic calls "proven approaches" for managing change, AI upskilling (training staff in AI skills), and driving adoption across diverse teams. Kwame can pass the pilot guidance to the technology team and use the material on change, upskilling and adoption for his own training plans.